After every sprint planning meeting, Kofi asks his AI assistant to write up what was decided. The summary is good, but it lives in his own chat. Twice this month a designer missed a moved deadline because Kofi forgot to forward it.

Multiplayer AI, as taught in Claude Academy's course "Building effective human-agent teams," addresses this gap. In multiplayer AI, the humans and AI agents on a team work together in a shared space. If someone there asks AI to summarize a meeting's decisions or to update the calendar, every human and every agent in that space can see it.

Kofi's current habit is single-player AI, meaning he uses AI by himself and information can stay siloed with him. Making the same request in the team's shared space puts the decisions in front of the designer, and in front of the team's agents, without a separate forwarding step.